A lab manager is writing an onboarding note for new students who will estimate the cell type mix in tissue slides, and she wants a short list of what tends to go wrong. Anthropic's bio-research plugin, in the GitHub repository anthropics/knowledge-work-plugins, has one. Its scvi-tools skill contains a spatial deconvolution guide, `spatial_deconvolution.md`, with a troubleshooting table for spatial transcriptomics analysis. Deconvolution means estimating cell type proportions at each spot from a single-cell reference. The table covers five issues, each with a cause and a solution:

- Few common genes: gene naming differs, so convert names (Ensembl ↔ Symbol).
- Poor deconvolution: the reference doesn't match, so use a tissue-matched one.
- All spots the same type: over-smoothing, so adjust model parameters and check reference diversity.
- NaN proportions: cell types are missing, so ensure all expected types are in the reference.
- Slow training: the spatial dataset is large, so reduce `max_epochs` and increase `batch_size`.